Plugin use in Cowork can be measured by volume or by variety. List User Activity (`GET /v1/organizations/analytics/users`), open to Claude Enterprise organizations with a `read:analytics` API key, reports both. How often plugins were invoked is `cowork_metrics.plugins_used_count`; how many different plugins were involved is `cowork_metrics.distinct_plugins_used_count`. Neither has a value until the organization has Cowork plugin-use metrics enabled, so expect null before then. The distinct figure carries two further caveats: over a date range its typical error is below 2%, and an aggregated row returns null when the count cannot be computed.